`active-speaker` fires in the Zoom Video SDK for Web when the active speakers change. The payload is an array, and each element holds a numeric `userId` and a `displayName` string. The array is sorted by volume, loudest first, so its first element is the loudest of the active speakers.

```typescript
client.on('active-speaker', (payload: {
  userId: number;
  displayName: string;
}[]) => {});
```